HIPAA: eligible. Zero data retention: eligible, subject to restrictions on Covered Models. Those two entries describe how data handling works for Messages API requests that tell Claude how many tokens to spend on text, tool calls and thinking. The feature they describe is effort, used on the `/v1/messages` endpoint by setting `output_config.effort` on the request.